At two in the morning, on-call engineer Rosa notices that traces from her company's Claude API usage have stopped showing up in the monitoring tool. She needs to see how the export is configured and when it last worked.

One call shows both. In the example response of List Telemetry Destinations (`GET /v1/organizations/telemetry_destinations`, a beta organization endpoint), each destination has a `traces` object and a `delivery_health.traces` object:

```json
"delivery_health": {
  "traces": {
    "last_error": "last_error",
    "last_error_at": "2019-12-27T18:11:19.117Z",
    "last_success_at": "2019-12-27T18:11:19.117Z"
  }
},
"traces": {
  "content_mode": "metadata_only",
  "enabled": true,
  "endpoint_url": "endpoint_url",
  "max_content_bytes": 0
}
```

The `traces` object holds `content_mode`, `enabled`, `endpoint_url` and `max_content_bytes`. Rosa checks `enabled` and the URL first, then reads `last_error` and compares `last_error_at` with `last_success_at` under `delivery_health.traces`.